**Does the 7-day lookback in `axt-verify run` count back from today's date?**

No. It counts back 7 days, by `created_at`, from the newest Access Transparency event that the previous run read on the Activity Feed. That overlap is longer than the feed's 2-business-day delivery time, so events listed late or out of order still land in a later run's window. The `--overlap` flag changes the duration.

Anything older than the window is not re-checked by `run`. To detect an older event that was removed from or rewritten on the feed, keep the events you export, re-export the same range later, and compare the two sets. The transparency log that `axt-verify` checks is in beta.